To call Get Workspace or Update Workspace on a Claude Platform organization's default workspace, you supply its ID, which both endpoints accept. A rename is off limits, since Update Workspace refuses a new name for this workspace. One way to find the ID is to read the `scope` field of a Developer API key scoped to the default workspace. Another is to inspect an API response from that workspace, where the ID arrives in the `anthropic-workspace-id` header.